The grid is finished, and the lawyer who ordered a review of a target company's contracts is unsure what should happen next. The `/tabular-review` skill of the corporate-legal plugin (repository anthropics/claude-for-legal) closes with a next-steps decision tree, a set of options that follows the `## Outputs` section of the plugin's CLAUDE.md. There are five default branches: draft the X, escalate, get more facts, watch and wait, and something else. The skill describes these as "a starting point, not a lock-in" and tells Claude to customize the options to what the review just produced. The choice among them stays with the person, or as the skill puts it, "The tree is the output; the lawyer picks."